**One loud failure and one quiet one**

A rejected request is easy to notice, and a feature that just doesn't run is easy to miss. Both occur in the Messages API on Claude 4.5 and earlier models when `messages` ends with developer-written `assistant` text, a prefill. The loud case is a 400 error, raised when structured outputs are also requested through `output_config.format`. In the quiet case the call succeeds, yet the response lacks a `thinking` block because the API handles thinking as off. That one arises from setting `thinking.type` to `enabled`.